**How to answer Steps 1 and 2 of `/ip-legal:cease-desist --send`**

Send mode of the cease-desist skill, part of the ip-legal plugin in Anthropic's claude-for-legal repository, drafts a cease-and-desist letter asserting your rights. Its first two steps establish the right and the conduct.

**1. Name the right.** Claude asks in one batch whether you are asserting a trademark, a copyright or both.

- For a registered trademark, say where it is registered (USPTO, EUIPO, UKIPO or a national office) and give the registration number and classes.
- For a common-law-only mark, give the first-use date and geographic scope.
- For a copyright, give the title, registration number and date, or say that it is unregistered.

Registered rights are then cited by number, and common-law rights receive a paragraph of first-use evidence.

**2. Expect a flag on an unregistered copyright.** The skill notes that US suits require registration for filed claims, and that statutory damages and fees require registration before the infringement. It attaches this warning: "We may not be able to file suit on an unregistered US copyright without registering first — `[SME VERIFY]` before the letter threatens litigation."

**3. Describe the conduct in specifics.** State who is doing it (entity name, individual or platform handle) and what is accused (the mark, copy or product, with samples attached or described). Say where it happens: a website URL, marketplace listing, physical retail or social media. Give the date you first observed it and the earliest use you can document. List the evidence, such as screenshots, receipts, a watch-service hit or customer confusion reports.

**4. Leave out the adjectives.** In the skill's view, "You sold product X on [URL] bearing the mark [Y] on [date]" beats "You have been infringing our rights," because adjectives betray a thin record.